Zoom's retry conditions decide which failed webhook deliveries are attempted again. According to the Zoom plugin's webhook server example in anthropics/knowledge-work-plugins, Zoom retries when the HTTP status code is 500 or above and when a network error occurs, such as connection refused or a timeout. It does not retry for codes 200-299 (success), 300-399 (redirects) or 400-499 (client errors).